Every month, Aisha, communications officer at a museum, has to tell the director how the website did in Google search compared with an earlier stretch of time. She has a file downloaded from her search reports and little patience for building the summary by hand. The plugin Google Search Console – Automations.app, listed in the Claude marketplace on claude.com, includes gsc-performance-baseline for this job. The skill summarizes four Search Console measures: clicks, impressions, CTR (click-through rate) and average position. It reports them over comparable periods, which matches the director's question about change over time. For input it uses either a Performance export, such as the file that Aisha already has, or an authorized report. It is one of the plugin's 12 read-only skills.